**Yesterday my Claude API key worked in the terminal. I opened a fresh window today and it's as if I never set it. Did the key break?**

The more likely cause is the way you set it. This command defines the variable for the current shell session only:

```bash
export ANTHROPIC_API_KEY="sk-ant-..."
```

A new terminal window is a new session, so run the export again there with your real key in place of `sk-ant-...`. Nothing else needs configuring afterward: both the Anthropic SDK and the `ant` CLI, Claude Platform's command-line tool, read `ANTHROPIC_API_KEY` automatically. Setting the variable for every new shell, or setting it on Windows, is a separate procedure from this one-session export.